**`usage-data/`, `plans/`, `tasks/`, `paste-cache/`, and `dev-mods/` in Claude Code**

These directories under `~/.claude/` each hold one kind of session data. `usage-data/` has `report.html` and timestamped report copies from `/insights`, along with the cached per-session analysis behind them. `plans/` has plan files written during plan mode. `tasks/` has task lists from the task tools, one directory per list. `paste-cache/` has the contents of large pastes, and `dev-mods/<session>/` has mods Claude wrote in that session. Claude Code deletes all of it once it is older than the `cleanupPeriodDays` setting.